Two different ways of expressing time show up in Claude API rate limit headers, and a parser has to treat them separately. A duration, counted in seconds until a request can be retried, arrives in `retry-after`. An RFC 3339 timestamp marking full replenishment of a limit arrives in the reset headers: `anthropic-ratelimit-requests-reset` for requests, `anthropic-ratelimit-input-tokens-reset` for input tokens, `anthropic-ratelimit-output-tokens-reset` for output tokens, and `anthropic-ratelimit-tokens-reset` for tokens.